**Zoom plugin: option names and meeting codes across versions**

The version drift guidance in the Zoom plugin, a partner-built Claude plugin in Anthropic's knowledge-work-plugins repository, opens with two recommendations for the Zoom Meeting SDK React Native wrapper. The first is to reconfirm option names on each wrapper upgrade. The second is to treat the returned numeric meeting codes as versioned behavior, meaning behavior tied to the version in use. Both follow from the guidance's premise that the wrapper and the native SDKs evolve.